On a small Alpine image with no JavaScript runtime, a freelance developer called Idris wants to add Anthropic's coding CLI, and he asks whether the installer will fetch the runtime by itself and which version he would get. The `claude-code` Dev Container Feature from the GitHub repository anthropics/devcontainer-features installs the Claude Code CLI globally and requires Node.js and npm. It can attempt to install Node.js automatically. According to the feature's README, this attempt is best-effort and works on Debian/Ubuntu, Alpine, Fedora, RHEL and CentOS, so his Alpine image is on the list. When it auto-installs, the feature uses a compatible LTS (long-term support) version, Node.js 18.x. To take this route, Idris lists only this feature in `devcontainer.json`:

```json
"features": {
    "ghcr.io/anthropics/devcontainer-features/claude-code:1": {}
}
```